**Body lists, sketch lists and `checked_at` in `document_integrity`**

`bodies_before`, `bodies_after`, `sketches_before`, `sketches_after` and `checked_at` belong to the `document_integrity` object of the claude-for-manufacturing plugin's geometry estimate contract, the object that records whether unrequested geometry entered the Fusion document. The four lists hold strings, with body names given as Fusion listed them, and `checked_at` is a timestamp with a zone. All five carry the contract's "Degrades" behavior and may be null. The worked example for part PN-4471-B fills them this way:

```yaml
bodies_before: []
bodies_after: ["Bracket_Upper"]
sketches_before: []
sketches_after: ["Profile_Top", "Bore_Sketch"]
checked_at: 2026-10-13T10:44:00-04:00
```